`/feature-dev` is the command of the Feature Development Plugin in the GitHub repository anthropics/claude-plugins-official. It is defined in `plugins/feature-dev/commands/feature-dev.md`, whose front matter describes it and hints at its argument:

```
---
description: Guided feature development with codebase understanding and architecture focus
argument-hint: Optional feature description
---
```

The argument is an optional description of the feature to build. Whatever the user passes is placed into the command's prompt through `$ARGUMENTS`, on the line `Initial request: $ARGUMENTS`, so that it becomes the starting request for the workflow.